To stop a discounted cash flow (DCF) spreadsheet from failing when a formula divides by zero or by an empty cell, the division can be wrapped in an IF statement that tests the divisor first and yields 0 if it is zero:

```
=IF([Divisor]=0,0,[Numerator]/[Divisor])
```

This is the remedy for #DIV/0! errors given in the DCF Model Troubleshooting Guide, the TROUBLESHOOTING.md file of the dcf-model skill in Anthropic's anthropics/financial-services repository.